Section 9.2 (Sample Size Determination) of FDA-Clinical-Protocol-Template.md, part of the clinical-trial-protocol skill in anthropics/healthcare, requires outcome assumptions for every study arm. For a dichotomous outcome this is the assumed event rate; for a continuous outcome it is the mean and variance. These values should be justified and referenced by historical data as much as possible. The protocol must also name the statistical method used to calculate the sample size and cite a reference for that method and for any software used.